**My agent ends with a long written report. Is that closing answer exempt, with the task budget applying just to the tool-using part?**

There is no exemption. Final text draws on the task budget the same way thinking and tool calls do, so leave room for it when you choose `total`. In Anthropic's example of a repository audit with a 100,000-token budget, the third request brings in a 1,200-token grep result, and Claude writes a 6,000-token findings report. That request costs 7,200 tokens, most of it the report. When Claude stops with `stop_reason: "end_turn"`, about 81,000 tokens remain. The feature is in beta on the Claude API for supported models such as `claude-opus-5-6`, with the header `task-budgets-2026-03-13`.